**Skill triggering versus skill quality in Claude Code**

A skill trigger in Claude Code, the moment Claude invokes a skill, tells you only that Claude found the skill. It doesn't tell you that the skill did what you intended. Knowing that a skill works takes two separate measurements. The first is whether Claude invokes the skill on the prompts where it should. The second is whether the output matches what you expect on the occasions when Claude does invoke it.